# Troubleshooting: a new person sees "Almost there" in Claude for Government

**Symptom.** A new colleague tries to sign in to Claude for Government and reaches a page that says **Almost there** instead of getting in.

**Cause.** No routing rule covers this person. Routing rules determine which organization in the tenant (the agency's deployment) each person lands in, and a new person is unable to sign in until some rule places them in one. In the setup wizard, this is the **Routing** step.

**Confirm it.** As a tenant administrator, open the tenant view of the web portal and go to **Identity and access**. The failed attempt appears under **Rejected sign-ins**. Select **Test in preview** to see whether any existing rule matches the person.

**Fix it.**

1. On the same page, find **Sign-in routing**.
2. Choose who the rule covers and which organization they should go to.
3. Select **Add rule**.
4. Run the preview again and check that the new rule matches.
5. Ask the colleague to sign in again.

**If they land in the wrong organization.** Rules are evaluated from the top of the list to the bottom, and the first one that matches decides the outcome. Look for a rule higher in the list that also covers the person.

**If you want to route by group.** Group-based routing depends on directory sync, also called SCIM provisioning, which brings users and groups in from your identity provider.

**Check the starting point too.** Sign-in must begin from a Claude app or from the web portal, which then forwards the person to the agency's identity provider. Have the colleague retry from one of those places.